**Server-side classifier review**

Server-side classifier review is a way for Claude Code's auto mode to get actions checked. Auto mode sends certain actions for review before they run. With server-side review, Claude Code asks the server to check those actions as part of the session's model requests, and this takes the place of sending classifier requests of its own. Where the server does review the actions, its verdicts are what decide whether each one runs.